A platform team ran a rename across forty services on Monday morning, and dozens of GitHub pull requests opened within minutes. Claude picked up most of them, but Priya's pull request, one of the last, got no attention.

The feature at work is PR Steward, the Claude Code feature that watches GitHub pull requests. When it has started on many pull requests in one Claude organization in a short time, it may not start on the next one. Priya should post a new top-level comment that begins with this command:

```
@claude steward
```

She then looks for the `claude-pr-steward-watching` label on the pull request. If that label still doesn't appear after her comment, the remedy is to post the same comment again later.